**`claude plugin eval`**

`claude plugin eval` evaluates a skill that ships in a Claude Code plugin. It runs each prompt in an isolated session, with the plugin and without it. The results are scored with graders, which you can define yourself or have the command write for you. When the score falls below a threshold, the command exits non-zero, so a CI pipeline can be gated on it.

```text
claude plugin eval
```